Priya leads a small web team and wants a last quality check to run whenever Claude Code wraps up a task, without anyone having to remember it. The example `code-quality` plugin, in the plugin-structure skill of Anthropic's plugin-dev plugin (GitHub repository anthropics/claude-plugins-official), shows one way to arrange this. It includes a bash script, `hooks/scripts/validate-commit.sh`, that validates code quality before task completion. The plugin's `hooks/hooks.json` registers the script as a command hook on the `Stop` event:

```json
{
  "Stop": [
    {
      "matcher": ".*",
      "hooks": [
        {
          "type": "command",
          "command": "bash ${CLAUDE_PLUGIN_ROOT}/hooks/scripts/validate-commit.sh",
          "timeout": 45
        }
      ]
    }
  ]
}
```

This excerpt omits the file's separate `PreToolUse` entry. The variable `${CLAUDE_PLUGIN_ROOT}` gives the command a portable path reference, so Priya does not have to hard-code where the script lives.